`/phone/sites/{siteId}/outbound_caller_id/customized_numbers` is the Zoom Phone API path for a site's customized outbound caller ID phone numbers. The partner-built Zoom plugin's Phone reference, in the anthropics/knowledge-work-plugins repository, shows three methods on it under the Sites tag. A `GET` lists the numbers, a `POST` adds numbers, and a `DELETE` removes them.

```
GET    /phone/sites/{siteId}/outbound_caller_id/customized_numbers   listSiteCustomizeOutboundCallerNumbers
POST   /phone/sites/{siteId}/outbound_caller_id/customized_numbers   addSiteOutboundCallerNumbers
DELETE /phone/sites/{siteId}/outbound_caller_id/customized_numbers   deleteSiteOutboundCallerNumbers
```